**Q: I'm building a little dashboard for our Claude beta Messages API traffic. Does a response say where the request was processed and how many server tool calls it made?**

Both details are in the `BetaUsage` object that reports a request's usage. `inference_geo`, a string or null, is the geographic region where inference was performed for that request. `server_tool_use`, a `BetaServerToolUsage` object or null, gives the number of server tool requests.

Note the difference in shape when you wire up the dashboard: the region arrives as a string, while the server tool count arrives inside an object instead of as a bare number. Either field can be null, so handle that case for both.